**Padded text for a café's shelf labels**

A café's label-printing assistant on `claude-haiku-5-5` passes text lines in which spaces centre the words, plus a list of sizes. The developer is drafting system prompt rules on how arguments should be written and wants to know what Claude is already told.

Sending `tools` to the Claude API makes it construct a tool use system prompt, which includes this passage:

```text
String and scalar parameters should be specified as is, while lists and objects should use JSON format. Note that spaces for string values are not stripped. The output is not expected to be valid XML and is parsed with regular expressions.
```

So the model is instructed to give a label line or a single number as is and to write the list of sizes in JSON. It is also told that spaces in strings are kept, which matters for padded labels, and that regular expressions parse its output, with no expectation of valid XML.